"Push the data capabilities: bring your data together" is lesson 34 of AI Fluency for Scientists (beta) on Claude Academy and takes 3 minutes. The learner downloads two open datasets about human hemoglobin and attaches both to a Claude chat. One is a 3D structure from the Protein Data Bank, measured by X-ray crystallography and made up mostly of coordinates. The other is a curated set of notes from UniProt on beta chain variants, which is mostly text.